**Per-user metrics objects in the Claude API's beta organization Analytics**

`BetaAnalyticsChatMetrics`, `BetaAnalyticsClaudeCodeMetrics` and `BetaAnalyticsClaudeTagMetrics` are daily metrics objects in the Claude API's beta organization Analytics API, each tied to one product. The first holds Claude.ai activity metrics for a single user on a given day. The second does the same for Claude Code. The third holds Claude Tag activity metrics, and it applies to a single linked user on a given day.

```
BetaAnalyticsChatMetrics object
BetaAnalyticsClaudeCodeMetrics object
BetaAnalyticsClaudeTagMetrics object
```